**`path` character and length limits in Create a Memory (Amazon Bedrock, beta)**

The `path` body parameter of the Claude API's beta Create a Memory endpoint on Amazon Bedrock names where a memory, a text document, sits inside a memory store. It can't contain control characters, format characters, or the line and paragraph separators U+2028 and U+2029. The string must be in Unicode Normalization Form C, and its length is limited to 1,024 bytes. The schema for `path` lists minLength 2 and maxLength 1024.